The shipping carrier that Ravi's online shop uses wants two things on every call: a token and an account number, each in its own header. His first attempt for Claude Tag stored only the raw token, without the word in front that the carrier expects.

A Claude Tag Bundle credential with `auth.type` set to `bearer` sends fixed headers, 1 to 16 of them. He creates it with the beta Claude API endpoint `POST /v1/organizations/claude_tag/bundles/{bundle_id}/credentials`. Each header has a `name` of up to 128 bytes and a `value` of up to 8,192 bytes. The value is the whole header value, including any scheme, and it is never returned.

```json
"auth": {
  "type": "bearer",
  "headers": [
    {"name": "Authorization", "value": "Bearer sk_..."},
    {"name": "X-Account", "value": "4471"}
  ]
}
```

Each header replaces one of the same name that the session sent.